`"resources": {}` is a capability that a Model Context Protocol (MCP) server can advertise in the `capabilities` object of its `server/discover` result, in protocol version `2026-07-28`. It declares support for the resources primitive, the data sources that give contextual information to AI applications. A server with this capability can handle the methods `resources/list` and `resources/read`.